AfterShip Channels for TikTok Shop, a plugin in the Claude marketplace, covers three commerce jobs according to its listing. It lets sellers publish DTC (direct-to-consumer) or Amazon products to their TikTok Shop. It keeps inventory, orders and fulfillment in sync. It also lets sellers track how each TikTok Shop is performing.